**Agenda for a call with our Anthropic account team about EFS**

*I've got a meeting booked and want to cover everything at once. We plan to offer EFS on Claude Models on Google Cloud (Anthropic managed). What does the account team handle?*

For Enterprise Frontier Safeguards (EFS) there, and on Claude Platform on AWS, the team handles these items:

- Confirming that your organization can offer EFS to customers, which must precede the remaining setup.
- Supplying those remaining setup steps.
- EFS for your own team's work in an internal organization, in place of the Verification Portal.
- One user profile for your whole application; ask before creating any profiles.
- Steps for a customer's own bucket and key; ask before the customer creates anything.
- Sending the eligibility list file.